**A customer wants to use their own S3 bucket with Enterprise Frontier Safeguards on Claude Platform. Is setup only a storage job?**

I figured we'd connect their bucket and be finished. Is there more to it?

**Answer:** There is more than storage. On Claude Platform, setting up a customer's own bucket and key for Enterprise Frontier Safeguards (EFS) covers three things: the bucket, the key, and the linked workspace, meaning a workspace tied to one customer's user profile. If the customer uses a key, don't send any request through that workspace, not even a test request, before the key is attached. A workspace on Legacy zero data retention (Legacy ZDR) can't have EFS turned on, so create a new linked workspace for that customer and move their traffic to it.